Dwayne, an IT engineer at an architecture firm on Claude Enterprise, has a spreadsheet of Plugins and teams. He is writing a loop that turns each row into a request and needs to know what goes into the URL.

The Set Plugin Installation Setting endpoint of the Plugins API takes two path parameters:

```
POST /v1/organizations/plugins/{plugin_id}/installation_settings/{target}
```

`plugin_id` identifies the Plugin and begins with `plugin_`, as in `plugin_01JyHfbRkZvD1gW7oTqXc3Ne`. `target` says whose setting is written and has two forms. The literal word `organization` writes the Plugin's organization-wide setting. The ID of an RBAC Group, which begins with `rbac_group_`, writes that group's own setting.

For rows marked "everyone", Dwayne puts `organization` in the path; for team rows, he puts the group's ID. He keeps in mind that writing `organization` ends the Plugin's inheritance of its marketplace's default.